**Q: Hostinger must have rebuilt its whole stack from scratch to ship Horizons, right?**

No. The application architecture of Hostinger Horizons, the company's AI website and web app builder, was not a whole new build. Anthropic's case study describes it as a hybrid that combines Claude's code generation capabilities with infrastructure Hostinger already had. The work divides into two parts. Claude handles prompt interpretation, which means working out what the user's description asks for, and it generates the code for ready-to-launch website components. Hostinger's own platform supplies the related services, such as hosting, domains, and professional email.